# Worked example: does a 600,000-word archive fit in Claude Opus 5.5?

A historical society wants Claude Opus 5.5 (`claude-opus-5-5`) to index a transcribed letter archive of 600,000 words. The model takes text and images as input and returns text, so scanned pages could be sent too, but this estimate covers only the transcript.

**Step 1: convert words to tokens.** The context window holds 1M tokens. On the current tokenizer, which arrived with Claude Opus 4.7, that equals roughly 555k words or 2.5M Unicode characters. The archive therefore comes to about 600 / 555 ≈ 1.08M tokens, which is too large. The figure of about 750k words per 1M tokens would suggest a comfortable fit, but it describes only models from before that tokenizer.

**Step 2: split the input.** Two halves of 300,000 words come to roughly 540k tokens each.

**Step 3: check the output limit.** Suppose each half needs a 200k-token index. The synchronous Messages API caps Claude Opus 5.5 at 128K output tokens, so one synchronous call cannot deliver it. The Message Batches API raises the ceiling to 300k tokens, a beta capability that requires the `output-300k-2026-03-24` beta header.

**Step 4: price one half.** Base rates are $4 per million input tokens and $20 per million output tokens, and the Batch API takes 50% off both.

| Item | At base rates | With the batch discount |
| :-- | :-- | :-- |
| 540k input tokens | $2.16 | $1.08 |
| 200k output tokens | $4.00 | $2.00 |
| Total | $6.16 | $3.08 |

Both halves together cost about $6.16 as batch requests. The word-to-token ratio is approximate, so the input figures are estimates.